**Q: Praxis AI results with Claude: any numbers on growth or grades?**

Anthropic's case study on Praxis AI gives a figure for each. Usage of the Praxis platform across higher education increased 15x, and CEO David James Clarke IV put a timeframe on that growth, describing it as "15x usage in 6 months." On the academic side, class averages improved by a full letter grade after professor digital twins were implemented. Those digital twins are virtual teaching assistants that Praxis builds with Claude in Amazon Bedrock to give students personalized help at any hour.